**Upgraded projects and project tags**

An upgraded project is what results when a classic claude.ai project, one that bundles chats, is upgraded to the new projects experience, where a project is one ongoing conversation in which Claude coordinates related work. New work runs in the upgraded project, and it has its own project ID. An integration that sets project tags through the beta Claude Enterprise Admin API has to plan for that second ID.